Output that feels off after a quick start of the regulatory-legal plugin (anthropics/claude-for-legal) usually points to a default setting that needs tuning, according to the message that closes the quick start, and the skill producing the output will name that default. To revisit just one part of setup, the user runs `/regulatory-legal:cold-start-interview --redo <section>`. To answer every question, the user can run `/regulatory-legal:cold-start-interview --full` whenever they like. Both commands invoke the plugin's cold-start-interview skill.